Kwame is building an online auction room and wants the sidebar of attendees to stay accurate: a new name when a bidder arrives, no name once they go, and a refreshed entry when someone renames themselves or mutes.

In the Zoom Video SDK for Web, three participant events cover these cases. `user-added` fires when a new participant joins, `user-removed` fires when a participant leaves, and `user-updated` fires when a participant's properties change, such as name, mute status or video status. The event-handling guide of the partner-built Zoom plugin, in Anthropic's knowledge-work-plugins repository, treats each payload as an array of participants and loops over it. The three UI functions below are the app's own.

```javascript
client.on('user-added', (payload) => {
  payload.forEach(user => createParticipantUI(user));
});
client.on('user-removed', (payload) => {
  payload.forEach(user => removeParticipantUI(user.userId));
});
client.on('user-updated', (payload) => {
  payload.forEach(user => updateParticipantUI(user));
});
```